**`claude auto-mode config`**

`claude auto-mode config` is the Claude Code command for confirming that a change to auto mode configuration took effect. Auto mode passes tool calls through a classifier, and repeated denials for one destination usually mean that classifier needs more context. After you add the destination to `autoMode.environment`, or after `/auto-mode-setup` drafts the entries, run:

```bash
claude auto-mode config
```